**Q: Some of our chats are tagged with a cost code but aren't inside any project. Why don't they show up under that code when I group by project tag?**

Reports by project tag in the Usage and Cost Analytics API (beta, for Claude Enterprise) consider only the tags set on claude.ai projects themselves. Usage that happens outside a project has no tag value in these reports, regardless of any tag on its chat or session, so it lands in a `null` row. If you want totals that count chat and session tags too, as the totals on the claude.ai "spend by project or tag" page do, you have to include chat and session tags in the report separately.